**Design note: limiting what a client assertion can do in Sign in with Claude**

*Context.* Our product has a back end, so its OAuth app for signing in with Claude is a confidential client. We authenticate it with `private_key_jwt`: our identity provider gives the back end a short-lived JWT, the client assertion, which proves to `auth.claude.com` that a request is from our app.

*Provider.* AWS, Google Cloud, and Kubernetes can all act as the issuer. If we adopt another OpenID Connect (OIDC) provider, the test is whether we can set the JWT's audience, because only then does it work as a federation issuer. A new issuer is added with **Register a new issuer** on the app's **Client authentication** tab in the Claude Console.

*Matching.* Any token from the selected provider that satisfies our conditions is accepted. A broad **Subject pattern**, which is checked against the token's `sub` claim, would therefore admit tokens issued to other workloads. We keep the pattern, or the claim conditions under **Advanced match options**, as tight as the back end permits.

*Lifetime.* An intercepted assertion remains usable by whoever holds it until expiry. We issue assertions with short lifetimes and stay within the issuer's maximum lifetime, 1 hour unless configured otherwise.

*Beta status.* Signing in with Claude is prerelease software, covered by our agreement with Anthropic (such as the Commercial Terms of Service) and the Service Specific Terms. Endpoints, parameters, and behavior may change, and it might not suit production use, which we weigh in rollout planning.

*Sequence.* Client authentication is the last of three setup steps, after choosing the client type and creating the app. Writing the sign-in code, testing, and publishing follow.